A QA manager opens the results file after a long agent run and sees every feature marked as passing. She asks whether anyone other than the builder agreed.

In the loop from anthropics/cwc-long-running-agents, an all-true file does not establish that by default. The builder is the one that writes `test-results.json`, the contract file. The verify-gate hook enforces that the builder reads evidence first, such as a screenshot or console log, before that write is allowed. The evaluator, a separate subagent that never saw the build, returns its own verdict of `PASS` or `NEEDS_WORK`, and this verdict is separate from the file.

The README gives the fix. If she wants "all true" to mean "independently confirmed," she should have her wrapper write the contract on `PASS` instead of leaving that write to the builder.